**I keep reading about "just-in-time retrieval" in context engineering. Does Claude Platform have a concrete feature that applies it?**

The tool search tool is one. Its on-demand loading of tool definitions is an instance of that broader just-in-time retrieval principle: material enters the context window when it's needed, not all at the start.

Here the material is your tool catalog. Tools marked `defer_loading: true` stay out of Claude's context at first. When a task calls for one, Claude searches, and the API brings in the matching definitions. A given request typically loads only the 3–5 tools Claude needs, even from a catalog of hundreds or thousands. Tool search is available on Claude 4.5 and later models.